Get Compliance Settings, a beta organization endpoint of the Claude API, can be called with curl against `api.anthropic.com`. The request below sets `anthropic-version` to `2026-10-21` and passes the API key from the `ANTHROPIC_API_KEY` environment variable as a bearer token in the `Authorization` header. It retrieves the organization's Compliance Settings, including whether the Compliance API is enabled.

```bash
curl https://api.anthropic.com/v1/organizations/compliance_settings \
    -H 'anthropic-version: 2026-10-21' \
    -H "Authorization: Bearer $ANTHROPIC_API_KEY"
```